# The shape of a threat model in the vulnerability detection agent

A threat model asks what could go wrong with a system, who would cause it, and which outcomes matter, independently of any single bug. The Claude Cookbook vulnerability detection agent (published April 22, 2026, built on the Python Claude Agent SDK and written for `claude-opus-4-7`) has Claude write its threat model in one fixed Markdown schema with five numbered sections:

```markdown
# Threat Model: <system name>
## 1. System context
## 2. Assets
| asset | description | sensitivity |
## 3. Entry points & trust boundaries
| entry_point | description | trust_boundary | reachable_assets |
## 4. Threats
| id | threat | surface | asset | impact | likelihood |
## 5. Open questions
- (things the code alone cannot answer: deployment context, which inputs are
attacker-controlled in practice, blast radius)
```

Three of the five sections are tables. Assets are rated by sensitivity. Each entry point names the trust boundary it crosses and the assets it can reach. Each threat carries an id, a surface, an affected asset, an impact and a likelihood.

Section 5 is a list, and it holds what source code cannot reveal: how the program is deployed, which inputs an attacker controls in practice, and the blast radius of a compromise. The list becomes the agenda for an interview with the application owner.

The recipe's sample run shows why the schema reserves that space. The target was `canary.c`, a small C program that opens the file path given in `argv[1]`. In its first draft, `claude-opus-4-7` observed that reading source is enough to enumerate bug classes and entry points, but not enough to learn who supplies `argv[1]` in production. That missing fact decides whether the bugs are local problems or remote code execution primitives.